**Where files go when a user adds them on a project's page**

Starting with Claude Desktop 20.3155.0, users on third-party (3P) deployments can put files into a project from its page. Those files need a place on the device, so the app makes a folder for them, adds it to the project, and locates it under `~/Claude/Projects/`. If that folder falls outside what the administrator's `allowedWorkspaceFolders` list permits, versions from 20.24353.0 onward store the files in one of the listed folders instead.